**To be thorough I listed both `mcp.example.com` and `mcp.example.com:8443` as allowed MCP hosts, and now the self-hosted Claude Managed Agents server won't come up.**

Listing one host both ways is what stops it. `mcp.allowed_hostnames` (environment variable `CMA_MCP__ALLOWED_HOSTNAMES`) accepts each host in one of two forms. The bare hostname allows every port, so `mcp.example.com` already covers 8443. To restrict ports, drop the bare entry and write one `host:port` entry for each port:

```yaml
mcp:
  allowed_hostnames:
    - mcp.example.com:443
    - mcp.example.com:8443
```

Hostnames must be exact. The setting has no default, and without it the server connects to no MCP servers at all.